**For search with Voyage AI, I copied `input_type="document"` everywhere, including for the user's question. It's all just text, so that's fine, right?**

The two sides of retrieval take different values. The `input_type` parameter tells Voyage AI which role the text plays: use `"document"` for the corpus you search through, and `"query"` for the question you search with. In Python with the `voyageai` package:

```python
import voyageai

vo = voyageai.Client()

documents = ["Rivers provide water, irrigation, and habitat for aquatic species, vital for ecosystems."]
query = "What do rivers provide?"

doc_embds = vo.embed(documents, model="voyage-4", input_type="document").embeddings
query_embd = vo.embed([query], model="voyage-4", input_type="query").embeddings[0]
```

Leave your corpus call as it is and switch the call that embeds the user's question to `input_type="query"`.